# Worked example: a Rust developer's first session on Claude Code 2.1.352

Priya writes a Rust service that calls the Claude API, and she runs Claude Code fullscreen in the Ghostty terminal. She has just updated to version 2.1.352, released December 17, 2026, and confirms it:

```
claude --version
```

**Writing the integration.** She uses the `/claude-api` skill to add an API call to the service. Rust support was added to that skill in this release, so Claude works with the Anthropic SDK for Rust in her project. Before the change, it would have suggested cURL.

**Scrolling back.** While reading through the transcript, she finds that scrolling doesn't speed up as it used to. The release turned fullscreen scroll acceleration off by default in three terminals: Ghostty, Terminal.app and Rex. She prefers the old behavior and restores it with this setting:

```json
{
  "wheelScrollAccelerationEnabled": true
}
```

**Publishing a report.** Finally she asks Claude to publish a 30 MiB report page with the Artifact tool. The size is within bounds, because the release lifted the limit on published pages and files to 32 MiB. Under the previous limit of 23 MiB, the page would have been 7 MiB too large. A 35 MiB file would still exceed the limit.